Camille, a freelance iOS developer, manages every tool on her Mac with Homebrew. Months after setting up her terminal coding assistant that way, she hears a friend describe features that her copy lacks, and she had assumed that it kept itself current.

Claude Code is available through Homebrew with this command:

```bash
brew install --cask claude-code
```

Homebrew installations of Claude Code do not auto-update, which explains her stale version. To receive the latest features and security fixes, she has to upgrade it herself, naming the cask (the Homebrew package) that she originally installed. For the `claude-code` cask the command is `brew upgrade claude-code`, and for the `claude-code@latest` cask it is `brew upgrade claude-code@latest`. If she would prefer background updates, the native install, which is the recommended method, updates automatically.